**Display names aren't allowed in self-hosted Managed Agents email addresses**

Adding a friendly name such as "Risk Alerts" next to an address breaks the settings of a self-hosted Claude Managed Agents server. The value has to be a single bare address in the shape `local@domain`, for example `alerts@example.com`. Edit the value and restart the server. You can recognize this problem by a log message that includes `must be one plain email address`.